An estimator is on a call with a customer who wants a lower price. He needs to know how far he can come down, but his predecessor used to tuck the profit into the metal cost, and he cannot see how much is there.

The quote-build skill in Anthropic's Claude for Manufacturing plugin forbids that practice. Margin is applied on top of the other costs, per the configured rules, and is always shown as its own line in the cost buildup. The skill's instruction is "Never bury margin inside another line." An estimator negotiating with a customer needs to know exactly how much room they have, and a margin folded into the material line is invisible both to them and to their manager.